The developer of a marathon training app sends Claude only the forecast text as a follow-up, assuming the question and the function description needn't be resent. In the Claude Messages API, the second request of a tool loop repeats the whole first request: `model`, `max_tokens`, `tools` and the original user message. Two messages are then appended. An `assistant` message carries the first response's `content`, both the `thinking` block and the `tool_use` block (Claude's call). A `user` message carries the result. With the other three fields unchanged, `messages` becomes:

```json
[
  { "role": "user", "content": "What should I pack for Lands End today?" },
  {
    "role": "assistant",
    "content": [
      { "type": "thinking", "thinking": "", "signature": "EosnCkYICxIMMb3L" },
      {
        "type": "tool_use",
        "id": "toolu_01T1x1fJ34qAmk2tNTrN7Up6",
        "name": "get_weather",
        "input": { "city": "San Francisco" }
      }
    ]
  },
  {
    "role": "user",
    "content": [
      {
        "type": "tool_result",
        "tool_use_id": "toolu_01T1x1fJ34qAmk2tNTrN7Up6",
        "content": "Morning fog, then sun. High of 64°F, wind 15 mph."
      }
    ]
  }
]
```